**When every later message in a conversation fails**

If a user of Claude Desktop on 3P (18.19841.1 or later) sees an error and each following message in the same conversation fails identically, check how the LLM gateway relays the provider's rejection of thinking blocks on models with preserved thinking. This pattern results when the gateway converts the rejection to a status that is neither `400` nor `422`, for example `403` or `500`, or delivers it as an error within a response stream that began with `200`.